**`microsoftAuthBroker` in Claude Desktop on 3P**

`microsoftAuthBroker` is a managed-configuration enum in Claude Desktop on 3P (third-party deployments), available since version 1.19367.0, that controls how Microsoft 365 signs in. The default `auto` uses the OS identity broker and otherwise the browser. `disabled` uses the browser only, and `required` fails without the broker. The broker is Web Account Manager on Windows and the Company Portal SSO extension on macOS. Linux has no broker, so `required` is not supported there.

```json
{"microsoftAuthBroker": "auto"}
```